**Seeing which plugin parts are used and where errors occur**

A developer investigating whether a Claude directory plugin fails to load on particular Claude Code versions, or whether one of its MCP servers is slow or returning errors, needs load errors, tool calls, error rate, and latency. These sit in the **Quality** group on the published plugin's **Usage** tab in the developer portal. To learn how frequently individual skills, commands, agents, hooks, and MCP servers get used, the developer reads the **Components** group on the same tab.